An internal request form at a solar-installer quoting tool collects details before a script registers a Google Cloud Storage bucket with Anthropic. Its developer wants to know which inputs to ask for and what to reject.

The registration is an Admin API request for customer-owned storage, part of Enterprise Frontier Safeguards (beta) on Claude Platform. It creates an External Storage, Anthropic's record of the bucket, whose `provider_config` takes four fields:

```json
{
  "type": "gcp",
  "project_number": "123456789012",
  "bucket_name": "acme-claude-retention",
  "region": "us-east5"
}
```

The form can fix `type` at `gcp`. It should send `project_number` as a string and turn away project IDs, which Anthropic refuses. It needs a `bucket_name` field. For `region`, it should accept one supported region from the **Connect storage** list in the Claude Console, never a dual-region or a multi-region.